Jack Hayford of Outtake, engineering lead for the company's agent platform, said he thinks some engineers feel apprehensive about building evals (repeatable, graded checks on an agent's runs) because they picture having to build a perfect case. His counterpoint was that building some version of evals from the very beginning makes agent development faster, regardless of how official or "perfect" those evals are. Outtake itself integrated agent evals from the start when building the Recon Agent, its cyber investigator on Claude.